Samir is adding response caching to a Model Context Protocol (MCP) server for a booking system. He has sketched a handshake step in which the client announces that it understands expiry hints, and only then does the server send them.

That step is unnecessary. MCP proposal SEP-2549 (Final, created 2026-04-09) requires no capability negotiation for its two caching fields: `ttlMs`, the freshness lifetime in milliseconds, and `cacheScope`, which is `"public"` or `"private"` and controls who may cache the response.

Samir drops the handshake and includes both fields in results for `tools/list`, `prompts/list`, `resources/list`, `resources/read` and `resources/templates/list`. Clients that don't understand `ttlMs` ignore it. The `listChanged: true` capability concerns change notifications, and a server MAY provide `ttlMs` without advertising it. Because the SEP is a historical record of the accepted design, the current MCP specification settles authoritative requirements.